A developer at a sports league keeps a trend chart of its Claude Enterprise security checks. Yesterday's data had one more row than today's, and the chart code fills the gap with a green mark.

That mark is unjustified. The Compliance API Security posture endpoint (`GET /v1/compliance/organizations/{organization_id}/security_posture`) leaves some controls out of its response and does not name them, and an omitted control must not be counted as Passed. Storing each response's `id` values lets the developer detect a disappearance by comparing against the same organization's earlier responses:

```python
def dropped_controls(earlier_ids, body):
    current_ids = {c["id"] for c in body["controls"]}
    return earlier_ids - current_ids
```

Anything in the returned set was listed before and is omitted now, so the chart can show it as missing. The comparison has a limit: it cannot find a control that no response has ever listed.